At the top level of a new Google Cloud Storage bucket, a developer on a hiking-route recommender expected folders for Anthropic's investigation requests and wonders what path the alerting job should use.

When a Case bucket for Enterprise Frontier Safeguards (beta) is set up on Google Cloud Storage with the Terraform file from the Claude Console, every path begins with a folder named after the Anthropic organization ID. Safety Cases, which ask the team to investigate messages, and Safety Notices, which Anthropic writes about them, sit one level down:

```
<organization ID>/review-cases/
<organization ID>/review-notices/
```

The alerting job lists both of these on a schedule with the JSON API's `Objects: list` method and alerts on each new object. A job copied from an Amazon S3 setup, where the prefixes are plain `review-cases/` and `review-notices/`, needs the organization ID folder added.